**Review comments on a team runbook for the Claude Security plugin**

A teammate drafted this runbook for scanning code and fixing vulnerabilities with the Claude Security plugin in Claude Code:

```text
1. Open any project folder, Git or not. Uncommitted work is fine.
2. Run /claude-security and pick Scan codebase.
3. Approve each permission prompt as it appears.
4. Run /claude-security, pick Suggest patches. Fixes are applied for you.
5. Open one pull request with all the fixes.
```

**Step 1, version control.** "Git or not" holds only for the full scan, which works in any directory. This runbook ends in patches, and patches require Git, as do change scans. Other version control systems aren't supported for those jobs.

**Step 1, uncommitted work.** Patches call for a clean working tree at scan time. Tell readers to commit all changes and untracked files, or to run `git stash -u` and leave the stash in place until the scan ends.

**Step 3.** Recommend auto mode instead. The plugin works best there, since the scan can go ahead without a permission prompt at each step.

**Step 4.** The second sentence is wrong. After you choose which findings to address, the reviewed patches are written to the report's `patches/` folder and are not applied automatically. Add a step: read each patch's note, then apply it from your shell at the root of the repository.

```bash
git apply <patch-file>
```

**Step 5.** Split this up. Each patch belongs in its own pull request.